**We started running Claude Managed Agents sessions. How does their token usage get attributed in the analytics API? I can't match it to any of our keys.**

For some Claude Managed Agents sessions, there is no key of yours to match. The Usage and Cost Analytics API (beta) attributes token usage from those sessions to an Anthropic-managed service account, whose ID has the form `svac_...`, and `api_key_id` is `null` for that usage.

If you try to resolve the ID against your own accounts, the lookup will come up empty, because the Anthropic-managed account isn't listed with the service accounts that your organization creates. This applies to some sessions, not all of them. Grouping by `actor`, the dimension for who a request is attributed to, shows this usage under the `svac_...` account.